Declarative management of Claude Platform resources has its own official Anthropic tool, separate from the client SDKs that act as Messages API clients. When the goal is to treat resources such as agents or workspaces as code, the tool to reach for is Anthropic's Terraform provider, which is identified as `anthropics/anthropic`.